A data team lead at a retail chain wants an assistant that can open spreadsheets, run analysis scripts and keep working through a long job, but her company does all its cloud work in one Google Cloud account and she would rather not start somewhere new. Claude Models on Google Cloud (Anthropic managed), the offering that brings the full Claude Platform to Google Cloud, fits that constraint. Anthropic says teams can use it to build agents that work with files, run code, use skills and handle long-running tasks, all from the Google Cloud account they already run. Her spreadsheets fall under working with files, her scripts under running code, and the lengthy job under long-running tasks. Anthropic operates the platform.